Tomás is building an internal report that shows a "before" and an "after" column for each change that users make to where their Claude Code plugins come from. Both columns stay blank on every row, and he has spent an afternoon hunting for a bug in his parser.

His parser is fine. The rows come from the `claude_code_user_marketplaces_updated` activity, which the Compliance API returns from `GET /v1/compliance/activities` when a user's Claude Code plugin marketplace selections are updated on Anthropic servers. On this activity type, `new_value` and `previous_value` are withdrawn and are never populated.

Tomás should drop those two columns and report what the activity does carry: `keys_written_count` for selections added or given a different source, `keys_deleted_count` for selections removed, and `deleted_all`, which is true when one request removed all of the user's marketplace selections.